"Fix the failing test in this project" describes a job, so in Claude Managed Agents (beta) it belongs in a user message. "You are a helpful coding agent." describes a persona, so it belongs in the agent's configuration. The platform keeps these separate: user messages should describe the work, while behavior and persona are defined by the system prompt in the agent's `system` field.